**`permissions.blockReadsOutsideWorkingDirectories`**

`permissions.blockReadsOutsideWorkingDirectories` is a Claude Code setting that, when `true`, makes Claude's file tools refuse to read paths outside the working directories, meaning the session's primary directory and any directories added to it. The refusal holds in every permission mode, `bypassPermissions` included. Files that Claude Code itself needs are exempt. The key has no effect on which files an MCP server opens.